Part of every request is held fixed by a Claude API message thread, the feature that lets calls after the first send only new messages. Levers that change a setting partway through a conversation therefore conflict with it. These include a model router, a top-level change of effort, a top-level change of thinking, an edit to `system`, and an edit to `tools`. Each of these alters something mid-conversation, which is the reason a thread and such a lever clash.